**Q: Odd one. Our Claude Enterprise settings say we have seats available, but I can't use "Add member." Is something broken?**

Check your outstanding invites first. In a Claude Enterprise organization, pending invitations count toward the seat limit, so invites that nobody has accepted can leave "Add member" unavailable even while seats show as available.

There are two ways out. You can revoke the pending invitations that won't be accepted, or you can purchase additional seats. Buying seats takes an Owner, a Primary Owner, or a custom role with the Billing permission set to "Can manage." Members whose tier is "No seat assigned" aren't the cause, because they don't count toward the limit.